A website-testing product has its workers capture screenshots, upload them to a storage bucket, and hand the agent a link to each image. With the workers pointed at a self-hosted Claude Managed Agents server, each of these tool results is rejected with a `400` error.

Workers are the processes that poll a self-hosted environment for work and send tool results back. On a self-hosted server they can't return images or documents by URL. Whenever a worker's tool result has a `url` source, the server responds with `400`.

The rule differs from the one for user messages, where a `url` source loads if the server calls the Claude API with no model gateway. To clear the error, the developer has to change the worker so that its tool results contain no `url` source.